Kenji owns a small architecture practice and is wary of handing his inbox, schedule and sales records to an assistant. His worry is that a message goes out or a deal gets moved while he is on a site visit.

The `call-list` skill in Anthropic's Small Business plugin, which builds an owner's daily call list, sets three approval gates for Claude. First, it must never send emails automatically; drafts are presented for owner approval only. Second, it must never create calendar blocks without owner confirmation, and the proposed list is shown first. Third, it must never update HubSpot deal stages automatically. Under these rules Kenji sees follow-up drafts and proposed time slots before deciding on them, and his deal stages are not changed automatically.